The YUV420 layout example in the Zoom plugin's troubleshooting guide for the Windows Meeting SDK works through a raw video frame that is 1920 wide and 1080 high. Multiplying 1920 * 1080 * 1.5 gives a total of 3,110,400 bytes. The Y plane comes first in the buffer and occupies 1920 * 1080 bytes. The U plane follows it and the V plane comes last, each of them holding 960 * 540 bytes, which is half the width times half the height.